**`tunnel_token_rotated`**

`tunnel_token_rotated` is a Claude Compliance API activity type recording that the Cloudflare connector secret for an MCP (Model Context Protocol) tunnel was rotated. The activity's `tunnel_token_id` holds the id of the newly issued token. The rotation invalidates the previous token, and the previous token's id is not recorded in this activity. Filter for it with `activity_types[]` on `GET /v1/compliance/activities`.

```
GET /v1/compliance/activities?activity_types[]=tunnel_token_rotated
```